**Are workload authorization grants generally available on some Claude models? And can our identity provider decide which agents get access?**

They're in beta on every model, offered through Managed Agents on the Claude API. Your organization has to request access. The feature lets an agent call an MCP server under its own identity, and requests need this beta header:

```
anthropic-beta: managed-agents-2026-04-01
```

Controlling which agents get access through an identity provider is likewise in beta. To get the integration details, name your provider when you submit the access request for workload authorization grants at https://claude.com/form/workload-authorization-grants.